**How much of our bucket can Anthropic's EFS read role actually see? All of it?**

Only six folders. In the Enterprise Frontier Safeguards (EFS) CloudFormation template, the role `anthropic-efs-${RoleDigest}-read` (`RoleDigest` being the 20 characters unique to the stack's role names) is limited to `slab/`, `media/` and `slab-manifest/`, plus the same three under `safeguards-data/`.

Within them it can fetch objects with `s3:GetObject` and `s3:GetObjectVersion`. It can also list with `s3:ListBucket` and `s3:ListBucketVersions`, restricted by this condition:

```yaml
Condition:
  StringLike:
    s3:prefix: ["slab/*", "safeguards-data/slab/*", "media/*", "safeguards-data/media/*", "slab-manifest/*", "safeguards-data/slab-manifest/*"]
```

On the KMS key that encrypts the bucket, the role holds `kms:Decrypt` and nothing more.